Half of a meal-kit company's engineers write Python and half write TypeScript. They want a single cheat sheet for the agent that drafts weekly menus, not two that drift apart.

One sheet works for Claude Managed Agents (beta). Every resource sits under `client.beta.*`, and the Python and TypeScript SDKs share identical method names, so `client.beta.agents.retrieve` or `client.beta.sessions.list` reads the same in both. The sheet needs a footnote for deployment runs, where the resource name is spelled differently:

```python
# Python
client.beta.deployment_runs.list(...)
client.beta.deployment_runs.retrieve(...)
```

```typescript
// TypeScript
client.beta.deploymentRuns.list(...)
client.beta.deploymentRuns.retrieve(...)
```

Those two methods, `list` and `retrieve`, are what the deployment runs resource offers in either language. The sheet does not extend to Go, which uses `client.Beta.*` and its own names, such as `New` and `Get`.